**Design note: tools as decorated closures in the Anthropic Python SDK**

The Claude Cookbook zoom-tool notebook (published November 22, 2025) defines its tool inside the function that asks Claude a question. Two design choices follow, and together they make the pattern easy to extend.

*The schema comes from the function.* `@beta_tool`, imported with `from anthropic import beta_tool`, reads the Python signature and the docstring and builds the tool's schema from them. The notebook documents each parameter in the docstring's `Args:` section.

*The images come from the closure.* Every image exists in two versions. The list `originals` keeps the full-resolution files that crops are cut from. The list `views` keeps the output of `prepare_image()`, which resizes an image to the size Claude sees, and the size of a view defines the coordinate space of Claude's pixel values. The `zoom` function closes over both lists, so its parameters are only coordinates and an index.

*Adding a tool takes two steps.* Decorate another function with `@beta_tool`, then include it in the `tools` list of the beta tool runner. The runner dispatches each call by tool name. The function below is an illustration that reuses `handle_zoom()`, the notebook's helper for cropping and magnifying:

```python
@beta_tool
def zoom_top_half(image_index: int = 0) -> list:
    """Magnify the top half of an image.

    Args:
        image_index: Which image to zoom into (0 for the first image, 1 for the second).
    """
    if not 0 <= image_index < len(originals):
        return [{"type": "text", "text": f"Error: image_index {image_index} is out of range"}]
    view = views[image_index]
    return handle_zoom(originals[image_index], view.size, 0, 0, view.width, view.height // 2)

runner = client.beta.messages.tool_runner(
    model=model,
    max_tokens=8192,
    tools=[zoom, zoom_top_half],
    messages=messages,
    max_iterations=20,
)
```